# How to Upgrade the Zoom Video SDK in an iOS App

These steps follow the advice in the iOS versioning reference of the Zoom plugin's video-sdk skill. The Zoom plugin is a Claude plugin for Zoom integrations, published under `partner-built/zoom-plugin` in the anthropics/knowledge-work-plugins repository.

1. **Read the release details on the developer support portal.** The reference notes that the SDK package ships without changelog content. Searching the downloaded archive for release notes will not turn them up, because the changelog is hosted externally.

2. **Audit deprecated APIs if the minor or major version changes.** Deprecated APIs are interfaces marked for retirement. When the upgrade crosses a minor or major version, the reference advises checking the deprecated APIs listed in the iOS reference.

3. **Recheck the Swift/ObjC bridge.** This is the layer through which Swift and Objective-C code work together. The reference advises reviewing it on upgrade, without limiting that advice to minor or major moves.

4. **Recheck framework embedding settings.** These settings govern how the SDK framework is embedded in the app, and the reference names them alongside the bridge as something to look at again on upgrade.

5. **Bring the backend along.** The claims in the tokens that your backend issues should stay on the same release train as the iOS SDK, that is, the same line of releases. Upgrading the client is therefore the moment to confirm that the token claims still match it.